A pharmacy-supply wholesaler has an agent that reconciles each delivery against its purchase order, and every Claude API response's token counts already land in the application log. The developer has been averaging those log lines, which yields a price per call. What the business needs is the price of one reconciled delivery.

Those logged `usage` objects are enough for a free cost-per-task baseline. The developer groups them by delivery, the completed task, rather than by request, and adds up four token counts for each group: regular input, cache writes, cache reads and output. Each count is multiplied by its own rate. Cache writes cost 1.25x input for the 5-minute duration and 2x for 1-hour, while cache reads cost a fraction of base input that differs by model. The rates and multipliers are taken from the pricing page when the calculation is made, not from memory.